Part 1 of the `cold-start-interview` skill is titled "The company" and is allotted 3-4 minutes. The skill belongs to the product-legal plugin in Anthropic's anthropics/claude-for-legal repository. This part opens by asking what the user's company does, which the skill calls "the single most important context." Its reason is that the playbooks of a SaaS vendor, a hardware distributor and a services firm are completely different.